The developer of a climbing gym's route-setting assistant wants a complete checklist: satisfy every item, and the wall diagram from the remote drawing tool is certain to arrive. No such checklist exists.

With the MCP connector (beta), through which the Messages API calls remote Model Context Protocol (MCP) servers, the reasons for omitting a tool's image come in two groups. Four cases always drop images: no `mcp-client-2026-11-21` header, a tool error, Claude Mythos Preview or a Claude 4.7 or earlier model, and a Microsoft Foundry deployment hosted on Azure. The second group holds cases where images can be dropped, such as animated or oversized ones, and those are examples, not a full list.

Sending `mcp-client-2026-11-21` is therefore necessary but no guarantee. The assistant should check the `type` of each block in the `mcp_tool_result` content and treat it as a picture only when the type is `image`.